`build_static_system(config, skills)` and `build_dynamic_context(...)` live in each role's `prompt.py` in anthropics/commerce-agents. The first renders identity, the most-turns rules, the fence notice and the skill index from the config and the installed skills, and its output is the same bytes for the life of a deployment. The second renders per-request material inside the role's data fence. For the shopping agent that means preferences, memory facts, the cart, the page, the account block and the time; for the merchant agent, the store context, memory facts and the time. Backend context blocks have a size cap of their own.